**Own CA on Argo CD: what should I change after the first MCP tunnel sync?**

*The first sync of our Claude Enterprise MCP tunnel stack worked with our own certificate authority. Am I done?*

One step remains. Turn off the setup component in your chart values and sync again:

```yaml
setup:
  skip: true
```

Without `setup.skip: true`, each full Argo CD sync runs setup again. The component has no way to check your CA or your domain against the tunnel. If it runs after someone changes the CA's Secret or the `tunnel.domain` value, it can hand running pods a certificate that the tunnel doesn't trust.